The 6-hour reauthentication point on Claude Platform on AWS is counted from the last user event in a Claude Managed Agents (beta) session. If an MCP Task (a long-running MCP call in a session with async tools) hasn't ended by then, the session goes idle with an error and the script never gets the result. A `user.message` sent before the 6 hours are up prevents this. That message doesn't reauthenticate a subagent's thread, so long MCP Tasks should run on the primary thread.